**Q: I set a tool to `"allow"` on our managed MCP server in Claude Desktop on 3P, so it should never prompt. A developer still got an approval prompt in a Code session. What did I misconfigure?**

Probably nothing, since `"allow"` doesn't mean "never prompts anywhere". In the `toolPolicy` of a `managedMcpServers` entry, `"allow"` lets the tool run without an approval prompt in tasks. In local Code sessions and in Code sessions on an SSH host, it doesn't pre-approve the tool, so the user can still see a prompt.

Tasks have an exception as well: some of a built-in server's irreversible actions need an `"allow"` under the tool's exact name. GitHub's irreversible actions are exempt from that requirement when a task runs in Auto mode on Claude Desktop 19.39161.1 or later.